**All my plugins live in subfolders beside the marketplace file. Is there any way to keep `./plugins/...` paths rather than rewriting every entry?**

Yes: put the marketplace in a git repository and tell users to add it with the repository URL. For a git source, Claude Code clones the whole repository, so an entry whose `source` is `./plugins/my-plugin` resolves to a directory that's really there.

How users add the marketplace is what matters. If they use a direct link like `https://example.com/marketplace.json`, Claude Code downloads only that file, and relative-path plugins fail to install with `its marketplace entry path does not stay inside the marketplace directory`. Share the repository URL in your instructions in place of the JSON link.